Jetpost, a shared-inbox plugin in the Claude marketplace, lists nine tools whose names concern workspaces, members, invitations or profiles. Five contain the word workspace: `create_workspace`, `get_workspace`, `invite_to_workspace`, `join_workspace` and `leave_workspace`. The remaining four are `list_members`, `get_invite_link`, `cancel_invitations` and `get_profile`. Workspaces and permissions are how Jetpost organizes notes by team and controls who can view, comment or edit.